"How one Anthropic seller rebuilt his team's workflows with Claude Code" is an article that Anthropic published on June 5, 2026. It profiles Jared Sires, who joined the company in 2024 as a startup account executive. Before then he had never written a line of code, and he had never opened a terminal. The article follows how he began building tools with Claude Code and reports that Anthropic's Sales team now uses them.